Step 2 of `marketing-monday`, the weekly growth briefing skill in Anthropic's Small Business plugin, triggers the `review-reputation` skill. Its inputs are public reviews, PayPal disputes, HubSpot tickets, complaint-language email threads, and pasted or exported reviews when nothing reads them directly. It outputs three to five themes with verbatim quotes, the reviews needing a reply, and customers who have gone quiet. The themes and the rating direction move into the brief, while drafted replies are held as a separate approval queue.